**Q: What does "prompt engineering" actually mean?**

Prompt engineering is a set of best practices for writing and improving the prompts that you send to Claude. The practices have two aims: Claude should understand exactly what you are asking for, and it should understand how you want it to respond. You can think of it as the craft of prompt writing, or as a toolkit that you reach for when drafting a prompt or revising one. It is distinct from prompt evaluation, which is the automated testing that measures whether a prompt is effective.